Renewing the proxy's server certificate happens through scheduled runs of `setup`, the setup component of a Claude Enterprise MCP (Model Context Protocol) tunnel. Whoever operates the tunnel should nonetheless keep a record of when its tokens and certificates expire. The items involved are the server certificate, the certificate authority (CA) that signs it, the setup token and the connect token, and the name for all four is tunnel credentials.